**`"type": "gcp"` in `external_keys.create`**

`"gcp"` is the `provider_config` type for registering a Google Cloud KMS key as a customer-managed encryption key (CMEK) through the Claude Platform Admin API. It is paired with `key_name`, which must be the full key resource name, the value that starts with `projects/`. The Python SDK call below needs an `org:admin` access token. Claude Models on Google Cloud (Anthropic managed) has separate CMEK steps.

```python
client = anthropic.Anthropic()

external_key = client.organization.external_keys.create(
    display_name="<friendly-name>",
    geo="us",
    provider_config={
        "type": "gcp",
        "key_name": "projects/<your-project-id>/locations/<region>/keyRings/<your-keyring-name>/cryptoKeys/<your-key-name>",
    },
)
```